# Choosing a Category Strategy with the Competitive-Brief Skill

Anthropic's marketing plugin, published in the GitHub repository anthropics/knowledge-work-plugins, includes a skill called competitive-brief that researches competitors and compares positioning and messaging. Among its positioning frameworks is a set of four category strategies, which are four ways a company can relate to the market category that buyers place it in. This guide matches each one to the aim it serves.

**If you do something genuinely different, create a new category.** The skill says to define the category and own it. It labels this route high risk, high reward.

**If you want buyers to judge the field by your strengths, reframe the existing category.** Reframing changes how buyers evaluate the category so that the evaluation favors you.

**If you intend to compete head-on, win the existing category.** Here you compete directly on the recognized criteria and out-execute rivals.

**If you want a narrower territory, niche within the category.** The goal is to own a specific segment, use case or audience.

Before settling on the positioning, check it against the five pitfalls that the skill names:

1. Does it position against a competitor rather than for a customer need?
2. Does it claim too many differentiators? The skill's advice is to pick the 1-2 that matter most.
3. Does it use category jargon that the customer does not use?
4. Is it built on features rather than outcomes?
5. Has the positioning been changing too frequently? The skill warns that this confuses the market.

A yes to any of these questions means the positioning has fallen into one of the listed pitfalls.